Running one unchanged configuration more than once gave results several tasks apart in Anthropic's measurements, so a small difference may be noise. Repeating the baseline ahead of any change shows how large that noise is and gives the adoption gate its bar. Overfitting is the other risk: prompt edits that suited only the tasks a search had seen were caught by confirming on a split it never read. Both safeguards decide whether to trust the Claude API skill's `/claude-api hillclimb` cost search in Claude Code.